Four developers at a small game studio each chat with an AI assistant separately. Before every milestone, one of them collects the useful bits from all four conversations and pastes them into a single planning note by hand.

Their setup is single-player AI, and their goal calls for a multiplayer agent. Claude Academy's course Building Effective Human-Agent Teams explains that multiplayer agents have different capabilities from single-player AI. They have their own identity, their own memory, and context they can share across the team or with other agents. Those capabilities allow humans and agents to work together on a shared goal, such as the studio's next milestone.

When the developers look for a replacement for the hand-built note, they should look for all three: an agent identity, agent memory, and context that can be shared with people and with other agents.